**Q: Our Claude Desktop settings will come from a bootstrap server, so I assume we can skip the MDM profile altogether?**

No, a profile is still part of the deployment. When a bootstrap server delivers Claude Desktop's configuration, the profile that you push through your device management tool carries only the bootstrap keys. On the plain MDM delivery model, by contrast, the profile contains the organization's full configuration. What changes is the content, not the handling: you export the bootstrap profile and deploy it the same way you would a full-configuration profile, with Jamf, Intune, Group Policy, or whichever MDM you run.